A founder of a small scheduling software company, Priya, wants to know why trial users stop logging in. She has never written an interview guide and isn't sure what information to record from each conversation.

With the Perspective AI connector from the Claude marketplace, her part is to describe the question she needs answered. Perspective AI runs customer research as conversations led by an AI interviewer, and the connector gives Claude the controls. According to the listing, Claude can take four steps from her description: design the study, write the interview guide, set the structured fields to capture, and launch it. The fields matter because Perspective AI returns structured data as well as quotes. Priya needs a Perspective AI account and signs in with OAuth before Claude can work in her workspaces.